A working group member has an early Model Context Protocol (MCP) add-on that she wants the project to back officially. She worries that every later tweak will then wait months for top-level review.

SEP-3392 (Extension Lifecycle, Final, created 2026-09-25) puts the heavy review at the entrance to Beta, the stage after Experimental. Entering Beta requires an Extensions Track SEP, a formal proposal that includes a Security Implications section. Beta is the first stage where the MCP project's name stands behind an extension, so it gets the full review SEP-2133 already required for official extensions.

Iteration inside Beta needs no SEP. Extension Maintainer approval is enough, even for breaking changes, because routing every change through Core Maintainer review would bottleneck extensions on a process that already takes months. Additive changes such as new optional fields should still be preferred.